**What can I filter or page by on `GET /v1/organizations/invites`? Anything required?**

Nothing is required. List Invites, in the Claude API's beta organization API, takes six query parameters, and every one of them is optional:

- `after_id` and `before_id` are pagination cursors, each holding an object ID.
- `limit` sets how many invites a page holds.
- `email` filters by the address an invite was sent to.
- `roles[]` filters by the invite's role and can be repeated.
- `statuses[]` filters by invite status and can also be repeated.

A bare request with none of the six is valid and returns a page of up to 20 invites.